**Our wrapper always attaches `top_p`, and requests to `claude-opus-5-6` come back 400. We never changed the value from the default, so why the error?**

The presence of the field causes it. Claude Opus 4.7 and later return a 400 for any request that carries `temperature`, `top_p` or `top_k`, and the default value is no exception. Your wrapper has to omit the field entirely when it targets one of these Opus models.

Moving the value into `extra_body` in the `anthropic` Python SDK 1.x doesn't help, because `extra_body` is merged into the request JSON as-is and the API still receives the parameter. These Opus models are stricter than Claude Sonnet 5.6, Sonnet 5.5, Sonnet 5 and Haiku 5.5, which on API version `2023-06-01` reject only non-default values.